A freelancer maintaining a guitar-tab practice app has spent an afternoon looking for a more powerful credential, hoping to export files and projects programmatically. The client has one Claude Console organization with nothing above it.

No such credential can be made there. An organization with no parent organization is a standalone Claude Console organization, and it cannot create a Compliance Access Key. The Compliance API's content endpoints require scopes that only a Compliance Access Key created in claude.ai can carry, such as `read:compliance_user_data` for chats, files and projects, so those endpoints are not available to it.

The Activity Feed, which records who did what and when, remains an option if the organization is eligible. An organization admin enables the Compliance API and then creates a Console Admin API key, which carries `read:compliance_activities` when created while the API is enabled.